**I'm writing a CI check for our agent definitions. What rule would catch a subagent whose web tools can never succeed?**

Assert containment: each listed agent's `allowed_domains` should sit inside the `allowed_domains` of the session's agent. In a Claude Managed Agents multiagent session (beta, header `managed-agents-2026-04-01`), a listed agent is one in the `predefined_agents` list of `subagents`, and its tools reach only hosts that every applicable allowlist covers. With no overlap, every call fails with `url_not_allowed`.

Run the check separately for `web_search` and `web_fetch`, since each tool carries its own list. Match the way the platform does: a domain covers itself and its subdomains, ignoring case. `docs.example.com` fits inside `example.com`, but `example.com` does not fit inside `www.example.com`.